# How to give a Claude Agent SDK agent a custom tool (Python)

A custom tool is a Python function that the model can call. In the Claude Agent SDK for Python (package `claude_agent_sdk`), adding one takes three steps.

**1. Decorate an async function.** `@tool` takes three arguments: the name that the model sees, a description of when to use the tool, and a schema. The description guides the model's decision to call the tool. The schema is a dict of ordinary Python types, which the SDK converts automatically.

```python
from claude_agent_sdk import tool, create_sdk_mcp_server, ClaudeAgentOptions

@tool(
    "repeat_word",
    "Use when the user asks to repeat a word a given number of times.",
    {"word": str, "count": int},
)
async def repeat_word(args: dict) -> dict:
    word = args.get("word", "")
    count = args.get("count", 1)
    return {"content": [{"type": "text", "text": " ".join([word] * count)}]}
```

All inputs arrive in the single `args` dict. The result goes back as a dict whose `content` list holds a text block.

**2. Bundle the tool into an MCP server.** `create_sdk_mcp_server` takes a name, a version and a list of tools.

```python
text_server = create_sdk_mcp_server(
    name="texttools",
    version="1.0.0",
    tools=[repeat_word],
)
```

**3. Hand the server to the agent and allow the tool.**

```python
options = ClaudeAgentOptions(
    mcp_servers={"texttools": text_server},
    allowed_tools=["mcp__texttools__repeat_word"],
)
```

The entry in `allowed_tools` follows the pattern `mcp__<server_key>__<tool_name>`, with double underscores between the parts. The `server_key` is the dict key written in `mcp_servers={...}`. Registering the same server as `mcp_servers={"words": text_server}` would turn the tool's full name into `mcp__words__repeat_word`. A sub-agent's `tools` list uses the same full form.